A Legacy Zero Data Retention (ZDR) arrangement limits an organization to one route into Enterprise Frontier Safeguards (EFS, beta) on Claude Platform on AWS: create a new workspace and select the **Enterprise Frontier Safeguards** card while creating it. Leave your traffic on the existing workspaces until you finish the setup check. The arrangement doesn't prevent Sealed Safety Data (encrypted prompts, responses and model reasoning) from going to Anthropic-managed storage. That might happen, even from a new workspace, until your bucket selection takes effect.